**`ALLOWED_ORIGINS` (MCP Inspector web backend)**

`ALLOWED_ORIGINS` is an environment variable of the MCP Inspector web backend that holds the origin allow-list as comma-separated entries. Setting it replaces the backend's default list rather than merging with it. Once the variable is defined, the origins written in it are the whole allow-list, and default entries are not added back.

```bash
ALLOWED_ORIGINS=https://inspector.example.com,https://tools.example.com mcp-inspector --web
```